On the Model deprecations page of the Claude Platform docs, every Claude model has its lifecycle status and retirement commitments published by Anthropic. Retirement dates for older models are looked up there too. A model marked retired may still be available on other cloud platforms, and the page says more about that. The URL is https://platform.claude.com/docs/en/about-claude/model-deprecations.